# Decision Guide: Official Claude App or Custom GitHub App for Claude Code Action

Claude Code Action's manual setup begins with the official Claude app at https://github.com/apps/claude. Anyone who prefers not to install it can create a custom GitHub App to use with the action, and thereby gains complete control over permissions and access.

## Decision 1: Is a custom app worth considering?

You may want one in any of these cases:

- The official app's permissions are broader than you want, and you need more restrictive ones.
- Policies in your organization prevent third-party apps from being installed.
- You use AWS Bedrock or Google Vertex AI.

## Decision 2: How should the app be created?

The recommended route is the app manifest, a pre-configured definition of the app and its permissions. It is also the fastest route, and it can be submitted in two ways.

**Choose the Quick Setup Tool** to have the permissions configured and the manifest submitted automatically. Download `create-app.html` and open it in a browser.

**Choose the manifest file** to submit the JSON yourself. Copy the contents of `github-app-manifest.json` from the action's repository and paste them into GitHub's "Create from manifest" option.

## Decision 3: Personal account or organization?

| Owner | With `create-app.html` | With `github-app-manifest.json` |
|---|---|---|
| Personal account | Click "Create App for Personal Account" | Visit https://github.com/settings/apps/new |
| Organization | Enter the organization name, then click "Create App for Organization" | Visit the organization's app settings |

A separate manual setup exists for those who prefer to configure the app by hand or need custom permissions.